Drafting a README for a pub-quiz question generator, a developer writes that the agent remembers which questions it has used, and that each session's conversation vanishes once the session is over. The second half is wrong.

The generator runs on Claude Managed Agents and keeps its used-question list in a memory store, a beta feature that carries text documents across sessions. An agent starts each new session with a fresh context, but the earlier sessions are stateful resources. Their transcripts persist until the developer deletes them.

The README's feature table also has a row for ZDR (zero data retention). Memory stores are not eligible for ZDR. The one exception is self-hosted Managed Agents under Legacy ZDR.

The corrected lines say that the feature is in beta, that it is not ZDR-eligible apart from that exception, and that transcripts stay until deleted.